**Two changes for Claude Code users in 2.1.94**

When a `settings.json` file fails to parse, its permission rules are not applied, and Claude Code 2.1.94 began telling VS Code users so with a warning banner. Picking up a session that belongs to another worktree of the same repo also changed: instead of receiving a `cd` command to run, the user is resumed directly by `--resume`.